**Enabling prompt caching in the Claude Messages API**

Prompt caching works on all active Claude models. The easiest way to enable it is automatic caching, which adds `"cache_control": {"type": "ephemeral"}` at the top level of the request body. In Python:

```python
client = anthropic.Anthropic()

response = client.messages.create(
    model="claude-opus-5-6",
    max_tokens=1024,
    cache_control={"type": "ephemeral"},
    system="You are an AI assistant tasked with analyzing literary works.",
    messages=[
        {
            "role": "user",
            "content": "Analyze the major themes in 'Pride and Prejudice'.",
        }
    ],
)
```

The alternative is explicit cache breakpoints, meaning at least one `cache_control` marker on individual content blocks.